**`programs.efs` is `null`: the four-step diagnosis**

`programs.efs` (`Programs.Efs` in C# and Go) reports a customer's Enterprise Frontier Safeguards (EFS) status on Claude Platform. On a platform that marks eligible customers, trace an unexpected `null` in order:

1. Retrieve the individual user profile without any beta whose name starts with `user-profiles-`, since some omit `programs`.
2. Retrieve it with the `platform-efs-attestation-2026-11-05` beta and check `policy_attestations` for a mark.
3. Mark the customer if no mark exists and you found them eligible. Never mark a user profile for your whole application.
4. Ask your Anthropic account team if a marked customer still shows `null`.